**Finding an organization's product settings in Claude for Government**

An organization owner who needs to adjust how Claude for Government behaves for everyone in their organization gets there in two moves. First, the owner opens the admin portal in its organization view. Second, the owner follows the path **Settings > Config**. The page that appears is the organization-level Config page, which holds the product settings that apply across that organization's membership.